**Page three of my Security posture sync keeps failing even after I retry. Should I skip it and carry on with the rest?**

End the run instead. When a request to the Compliance API Activity Feed still fails after the Compliance API's error-handling retries, stop there and let the schedule take over. The next run starts with no cursor and reads its whole look-back window again, 4 hours for the frequent job, so it requests the activities on the failed page once more. Activities stored before the failure are dropped by deduplication on `id`. One limit applies: if runs keep failing, or stop, for longer than 4 hours, the missed activities are collected by the next daily re-read, which looks back 15 days.